Many members of the community library where Samuel runs the help line are uneasy about downloading software. Before he approves a tool that lets staff see a member's browser, he asks what members would have to set up on their computers.

With the Zoom Cobrowse SDK, the customer doesn't need to install anything. The SDK is pure JavaScript delivered via CDN, and no plugins or extensions are needed. The setup work falls on the library's web developer, who integrates the SDK into the website so that the page loads it from Zoom's CDN address.

For a member, using the example page in the Zoom plugin's get-started guide means clicking "Start Support Session" and sharing the 6-digit PIN that appears with the agent, who enters it to connect.